Ling, an admin at an education software company, left automated reviewing switched off for an internal tools repository to keep costs down. A developer there now proposes adding a file of sign-off rules, and Ling assumes that it can't lead to any review charges.

It can. The file is a policy for Claude Approvals, the public-beta agent in Claude Ship that starts when such a file is merged to the default branch. Anthropic's announcement of November 23, 2026 warns that a policy can start billed reviews even where Code Review is off. The Claude Ship agents are billed on tokens through usage credits, separately from the plan's included usage. Ling should weigh that cost before the file is merged. If the agent is already running and unwanted, an Owner can turn Claude Approvals off.